Pluto, the example organization in Claude Academy's course on deploying Claude Enterprise, assigns surfaces (places members use Claude) according to its objective and each group's work. Every group gets Claude chat and Claude Cowork, because Pluto's objective is broad daily use. Claude Code goes to Engineering and Platform, whose daily work is writing code. The remaining surfaces phase in group by group as the work calls for them.